**Re-ranking with Claude: what are the steps, in order?**

There are four, and the first two are what a hybrid retrieval pipeline already does.

1. Run your existing hybrid search, meaning the vector search and the BM25 search.
2. Merge the results from both, just as you did before adding re-ranking.
3. Send the merged results to Claude together with a re-ranking prompt.
4. Get back a reordered list of the most relevant documents.

Claude enters only at step three, so it works on the candidates that your indexes have already found. The re-ranking prompt is the part that gives Claude the user's question and those candidate documents and asks for the most relevant ones first.